**We run overnight sessions with nobody watching and count on the 500-reply cutoff to stop runaway turns. Is that still a safety net in self-hosted Claude Managed Agents 0.20.0?**

Not for turns that call sandbox tools or custom tools. On 0.20.0, such a turn carries on past 500 model replies and can run with no limit, so the cutoff you've relied on won't contain your spending.

Use a session budget instead, and set one on every unattended session. When you enter the amount, remember that a Managed Agents budget is expressed in cents: "500" means $5. Handle this as part of your upgrade preparation, ahead of the maintenance window.